The six Agent Skills spec fields (`name`, `description`, `license`, `compatibility`, `metadata`, `allowed-tools`) are all accepted by Claude Code, so a `SKILL.md` whose frontmatter follows the spec loads in Claude Code without changes. The same frontmatter avoids the unexpected-key error on claude.ai upload, on the Skills API and when packaging with `package_skill.py`. Field names are not the only check on those paths: the Agent Skills spec and the Skills API requirements define everything else that they validate.